Nobody on a video-game studio's team can say which dialogue prompts get declined by the Claude API, or on which model. The level tools are written in C#, the build service in Go, and the community site in PHP.

Two debugging habits answer the question. The first is logging: for each refusal, record `stop_details.category` and `model`, which shows the prompts and models that produce refusals. The category field is spelled differently by SDK language:

| Language | Field |
|---|---|
| Java, PHP | `stopDetails.category` |
| C#, Go | `StopDetails.Category` |

The second is reading traces. With API tracing, a request's span has the refusal category and the model that served the request.

The category can be `null` when a refusal maps to no named category, so the logging code should detect refusals by `stop_reason`.